**The setup component's success line**

The setup component of a Claude Enterprise MCP tunnel, run on Docker Compose as the `setup` service, prepares the proxy's certificate files in `data/`. Its log closes with `init completed successfully` when the run has worked, whether you used a setup token or your own CA. When a run with a setup token fails, the recovery has three parts: keep the `data/` directory, correct the setup error, and run the same command again.